**User-added marketplaces in Claude Desktop on 3P**

A user-added marketplace in Claude Desktop on third-party (3P) stays in the part of the app where the user added it, which is either **Code** or the rest of Claude Desktop. A marketplace added in **Code** remains in **Code**, and one added elsewhere remains outside it. Plugins that the user installs from such a marketplace in **Code** load only in Code sessions.